Of the dozen custom tools on Owen's purchasing agent, just one, `supplier_catalog`, returns links worth following. Listing the other eleven to exclude them seems backwards to him.

An `only` filter in Managed Agents states the rule directly. Inside the `web_fetch` override's `url_sources`, it lets only the named tools' results contribute URLs that may be fetched. For custom tools, it goes under `client_tool_results`:

```json
{
  "name": "web_fetch",
  "url_sources": {
    "client_tool_results": {
      "type": "only",
      "tools": [{"type": "tool_reference", "name": "supplier_catalog"}]
    }
  }
}
```

The filter's `tools` list needs 1 to 128 entries with distinct names, and each must be a custom tool in the agent's `tools` array. An empty list is rejected; to allow no tool's results, Owen would use "none".

This override belongs in `agent_toolset_20260401`'s `configs` on the Claude API's beta Create Agent endpoint (`POST /v1/agents`, `anthropic-beta` header `managed-agents-2026-04-01`).